**First time storing Claude chats. With Claude Mythos 5.2, what do I do with the `thinking` blocks when I save a conversation and resume it later?**

Keep them, and send them back exactly as you received them on every turn. That includes `thinking` blocks that are empty; don't filter those out when you save or reload.

The account you resume through matters too. Replay each stored conversation through the account that produced it, or through an account linked to that one. If Claude Mythos 5.2 thinking blocks arrive from a different, unlinked account, the API drops them, and the model continues without that earlier reasoning. If you work with several accounts, record which one produced each `claude-mythos-5-2` conversation.